**Q: An Owner gave me a setup token for our Claude Enterprise MCP tunnel. How do I hand it to setup on Docker Compose, and how will I know it worked?**

On the first host, go to the deployment directory, run this block, and paste the setup token at the prompt:

```bash
(
  printf 'Setup token: '; read -rs API_TOKEN; echo
  export API_TOKEN
  docker compose run --rm -T -e API_TOKEN setup </dev/null
)
```

The block reads the token into `API_TOKEN` and passes it to the setup component. A successful run has a log that ends with `init completed successfully`. Setup writes its certificate authority (CA) and the proxy's server certificate to `data/`, and it keeps a CA that it finds there. Don't run it on an added host.